# How to run the MCP Inspector in Docker with persistent, encrypted secrets

Inside the MCP Inspector container, the server list, OAuth state and secrets are stored under `/home/node/.mcp-inspector`. That path is in the container's writable layer, so `--rm` throws it away and each run begins empty. A volume mounted there preserves it, with one side effect: file storage of secrets is switched on, and the file is plaintext until you supply a key.

Without a key, each OAuth token the Inspector acquires, and each client secret and stdio `env:` value you save, goes unencrypted into `secrets.json` on the volume. Root can read it, as can every member of the host's `docker` group and anyone holding a backup, snapshot or copy of the volume.

**1. Generate the key.** Put it in a file that only you can read, away from the volume, the volume's backups and any repository:

```bash
mkdir -p ~/.config/mcp-inspector
(umask 077 && openssl rand -base64 32 > ~/.config/mcp-inspector/secret-key)
```

**2. Start the container with the volume and the key file.**

```bash
docker run --rm -p 127.0.0.1:6274:6274 \
  -v mcp-inspector-data:/home/node/.mcp-inspector \
  -v "$HOME/.config/mcp-inspector/secret-key:/run/secrets/mcp_inspector_secret_key:ro" \
  -e MCP_INSPECTOR_SECRET_KEY_FILE=/run/secrets/mcp_inspector_secret_key \
  ghcr.io/modelcontextprotocol/inspector
```

The key is mounted read-only, and `MCP_INSPECTOR_SECRET_KEY_FILE` holds its path inside the container. Avoid `-e MCP_INSPECTOR_SECRET_KEY=…`, since a key passed as an environment variable can be read by anyone able to run `docker inspect` or `docker exec`.

**3. Reuse the key.** Supply the same key on every run.

Encryption does not remove all exposure: secrets on disk carry moderate risk even when encrypted.